Output tokens can be billed for text that never reaches the caller. On the Claude API with the server-side fallback beta, this happens when a model begins answering, refuses partway, and another model takes over without seeing the partial answer. The returned `content` opens with `fallback` blocks and continues with the fallback model's work alone, while `usage.iterations` still counts the dropped output. That is how a non-streaming server-side fallback response is built.